A Python prototype of a bootstrap tool at a ski-resort lift-pass vendor will later be rewritten in Go by another team. It has two opening tasks: look up the Anthropic organization, then make a fresh area for the live app.

Both belong to the Claude Platform Admin API, which manages the organization and does not send messages:

```python
org = client.beta.organization.retrieve()
ws = client.beta.organization.workspaces.create(name="Production")
```

`retrieve()` fetches organization info. `workspaces.create` returns the new workspace, and later calls such as `workspaces.members.add` take its `ws.id`. The port is mostly a matter of spelling, because each operation keeps the same shape in every SDK language (releases from August 26, 2026 on). Go uses `client.Beta.Organization`, where organization info is `Organization.Get(ctx)`, and Java uses `client.beta().organization()`.